**Q: Any way to get faster output from a Claude model? I can pay more.**

Yes, look at fast mode on Claude Platform. Fast mode delivers up to 2.5x higher output speed, and it is billed at premium pricing. The 2.5x figure is an upper bound on the gain in output speed, so plan for "up to" that amount. Fast mode is available on supported models, which means you need to confirm that your chosen Claude model is one of them before you design around it. Because it raises both speed and price, include the premium in your budget for development and production usage.